**There's no user in my Okta service app's flow, so what ends up in `sub`? I need something for my Anthropic federation rule to match.**

With the `client_credentials` grant, Okta sets the access token's `sub` claim to the application's Client ID. It sets `iss` to the issuer URL of the authorization server.

A federation rule in Claude API Workload Identity Federation describes the tokens that map to a service account. To match your Okta service app, put its Client ID in `match.subject_prefix`:

```json
"match": {
  "subject_prefix": "0oa1b2c3d4e5f6g7h8i9",
  "audience": "https://api.anthropic.com"
}
```

In this example, `0oa1b2c3d4e5f6g7h8i9` is the Client ID that Okta generated when the **API Services** app integration was created. Replace it with your own.